**Our team keeps burning through its AI coding allowance before the month ends, and someone mentioned Zencoder tackled exactly that. What was the problem they saw, and how did they address it?**

Predictable billing was what Zencoder most wanted to offer, according to Anthropic's case study on the company. Its enterprise customers had no way to estimate budget, so they were running out of AI capacity by mid-month and had to limp along until the next billing cycle. Cost-efficient access to Opus 4.1 and Max plan subscriptions let Zencoder provide predictable billing, with higher token limits and daily resets.